A hotel group's planning lead has read trend reports in which a firmly established shift and a speculative one look equally certain. He wants each item labelled so that he can tell them apart when he sets next year's priorities. The `/market-trends` slash command in the research-agent demo of anthropics/claude-agent-sdk-demos ends its prompt with this instruction:

```markdown
Include a "Trend Confidence Score" (High/Medium/Low) for each identified trend.
```

The Trend Confidence Score is a rating with three levels, High, Medium and Low, and it is requested for every trend the report identifies, not once for the whole report. After running `/market-trends hospitality`, he would look for one of those three labels on each trend. The line appears under the Output Format heading of `research-agent/.claude/commands/market-trends.md`.